**Five mistaken beliefs about IAM access on Claude Platform on AWS**

Each belief below concerns AWS IAM actions in the `aws-external-anthropic` namespace, which govern the API routes of Claude Platform on AWS.

*"Anyone with `GetWebhook` can copy the signing secret."* `GET /v1/webhooks/{id}` returns webhook metadata only. Signing secrets are write-only.

*"Reading a vault credential shows its secret."* Secret fields on a credential are write-only too, and `GetVault` never returns them.

*"Read-only users see only the names of memory stores."* The `AnthropicReadOnlyAccess` managed policy contains a `Get*` wildcard, and so do `AnthropicInferenceAccess` and `AnthropicLimitedAccess`. That wildcard includes `GetMemoryStore`, which opens a store's metadata, all of its memories and its memory version history.

*"Denying the four memory store write actions means this principal cannot cause a write."* A deny on `CreateMemoryStore`, `UpdateMemoryStore`, `ArchiveMemoryStore` and `DeleteMemoryStore` does shut every write route under `/v1/memory_stores`. One indirect path remains. If the principal holds `CreateSession`, it can attach a store to a session, the attachment defaults to `read_write` access, and the agent running in that session can then write to the store.

*"`ProcessEnvironmentWork` is a general environment permission that any developer may hold."* The action exists so that a self-hosted sandbox worker can poll for, acknowledge, heartbeat, stop and post results on environment work items. It belongs only on principals that run such workers, and the `AnthropicSelfHostedEnvironmentAccess` managed policy includes it.